**Q: What does `user.interrupt` do for me, and what doesn't it do, when all I want is to swap an MCP server on a busy session?**

In Claude Managed Agents (beta), an agent update needs an `idle` session. For a `running` one, send the `user.interrupt` event by itself, wait until the status becomes `idle`, and then update `mcp_servers`.

There are two limits to know. The interrupt leaves an open workflow run open, so the update still returns a 400 error until every run has ended. It can also cost you work: a session with async tools can stay `running` while the agent is only waiting, and interrupting it ends the work that the agent was waiting for.